Late one evening, freelance developer Hana copies a server example from a Claude Academy lesson into a new project. She installed the MCP Python SDK without specifying a version and ended up on version 2. Her script stops on its first line:

```python
from mcp.server.fastmcp import FastMCP
```

She checks her spelling several times and finds nothing wrong.

The cause is a rename between major versions. In version 1 of the MCP Python SDK, the library for building Model Context Protocol servers in Python, the server class is called `FastMCP`. Version 2 renamed it to `MCPServer`, so the version 1 import above fails on version 2. Because the code Hana is following targets version 1, the direct fix is to install `"mcp[cli]<2"`. With version 1 in place, the import works and she can create her server with `FastMCP`.